**`category`, `threat_level` and `aliases` in asset-comps**

`category` is the field in the asset-comps skill's `enumeration.json` (Anthropic's anthropics/life-sciences repository) that sorts each competitor drug into one of six groups, two of which use "soc" for standard of care. Alongside it, `threat_level` holds a number and `aliases` holds alternative names such as a code name, a brand name or a regional partner's name.

```json
"aliases": ["[code name, brand name or a regional partner's name]"],
"category": "[same_target|target_specific_soc|baseline_soc|adjacent_mechanism|other_pipeline|withdrawn_failed]",
"threat_level": 1
```